During a routine review at a video streaming company, an engineer notices that a test script on a neighboring machine can send requests to the component that relays Claude's calls to the internal content-catalog tools. The requests get forwarded, and nobody gave the script a credential.

This is expected behavior for an MCP tunnel in Claude Enterprise. The tunnel's proxy decrypts requests and forwards them to MCP servers, and it doesn't authenticate whoever calls it. Any process able to reach the proxy can reach the MCP servers behind it, and that includes callers inside the company's own network. Anthropic's restriction on tunnel access stops callers on the internet, and the TLS session doesn't prevent this internal access.

The fix belongs on the catalog's MCP server: require OAuth there, and do the same on every other MCP server behind the proxy, so a request that arrives without valid authorization can't use the tools.